**Honestly, why the extra hoop? An API key already proves who I am, so why does the Admin API want a token for invites and role changes?**

The reason is what happens after a leak. Invites and role changes are among the Admin API's sensitive actions in a Claude Console organization: requests that can change who has access, weaken the organization's protections, or move its data. A stolen credential that can send them does real damage.

An access token with the `org:admin` scope is short-lived, which limits the harm if it gets out. That's why it is the default credential for these requests and API keys are refused by default. An admin can turn on an exception for API keys, but then anyone who finds a leaked key can perform these actions too.